Four environments appear on the whiteboard at a solar-panel installer: a GitHub Actions test run, a quoting service on AWS, a photo-labeling job on Google Cloud, and a scheduler in Kubernetes. All of them call Claude, and the platform lead wonders what extra product he must add so that they can stop carrying stored secrets.

Each of the four already supplies the piece he is looking for. Workload Identity Federation (WIF) on Claude Platform gives workloads short-lived tokens, and it depends on an identity provider, meaning a service that issues a workload a signed token stating what it is. GitHub Actions, AWS, Google Cloud, and Kubernetes all issue these. Many platforms label them OIDC tokens.

WIF can't operate without an identity provider. Any job he later places on a host that issues no such token would use a Developer API key.